Admin API keys cover three of the main organization resource types in Anthropic's beta Terraform provider on the Claude API: `anthropic_workspace`, `anthropic_workspace_member` and `anthropic_external_key`. They do not cover `anthropic_service_account`, `anthropic_workspace_service_account`, `anthropic_federation_issuer`, `anthropic_federation_rule` or `anthropic_federation_rule_workspace`. Those service account and federation types call for a login or federation profile that has the `org:admin` scope.